**Worked example: finding the PHP syntax for refusal fallbacks**

Marta maintains a PHP application that calls the Claude API through the Anthropic PHP SDK. Her frontend colleagues use the TypeScript SDK and have sent her a refusal-fallback snippet copied from their repository's examples, with the note "just convert this."

*Step 1: she sets the TypeScript snippet aside.* The two SDKs spell things differently even for simple access paths. The beta agents namespace, for instance, is `client.beta.agents` in TypeScript and `$client->beta->agents` in PHP. For exact syntax, the example written for her own language is the one to follow, and a hand translation is not a substitute.

*Step 2: she opens the PHP repository.* At `https://github.com/anthropics/anthropic-sdk-php` she looks in `examples/`, the directory where every Anthropic SDK repository keeps programs that run as they are.

*Step 3: she confirms that the topic is covered.* It is, because the refusal-fallback (`fallbacks`) examples are part of `examples/` in all the SDK repositories other than Rust's.

*Step 4: she reads both approaches.* The examples treat refusal fallback from two sides:

- On the client, the application registers middleware and works with fallback state.
- On the server side, the `fallbacks` parameter is used.

*Step 5: she writes her code from the PHP program.* Whichever approach she adopts, she takes its names and argument shapes from the PHP example.

Had Marta's service been written in Rust, step 3 would have ended differently: she would have found runnable examples there, though none for refusal fallback.